Nothing is purchased up front to start sending requests to Claude in Microsoft Foundry. A customer has no pool of credits to draw down and no commitment to meet, and the monthly invoice covers usage that has already happened, meaning it is issued in arrears. The unit that this usage is expressed in, which is a measure and not a prepaid credit, is the Claude Consumption Unit (CCU).